**Q: Which settings control SSH connections in Claude Code Desktop, and where do they go?**

There are three to know for adding and restricting connections. `sshConfigs` adds SSH connections to the environment selector in Desktop. `sshHostCommands` also adds entries to that selector, but for SSH connections whose host comes from a command. Both keys belong in user settings (`~/.claude/settings.json`) or in managed settings, which are the settings an organization deploys; project and local files are outside their scope.

The third, `sshHostAllowlist`, restricts instead of adding: it limits which hosts Desktop SSH sessions can reach. That key is managed-only, so it is set through your organization's deployed settings and not in your personal file.